Four kinds of modernization work suit agentic coding tools such as Claude Code, in Anthropic's account: migrating between languages, modernizing platforms, transforming architecture and modernizing integrations. The stated reason to take them on is that technical barriers keep organizations from delivering innovative customer experiences and operational improvements, and modernizing code removes those barriers. This list and rationale appear in the Code Modernization Playbook, in the chapter titled "Real-world code modernization use cases."